# Anatomy of the default hold notice in the legal-hold skill

A legal hold notice instructs named employees, called custodians, to keep material that may be relevant to a dispute. The `legal-hold` skill in the litigation-legal plugin of Anthropic's claude-for-legal repository ships a default notice template, used when no house template is configured.

**Heading and opening.** The top line carries the marking "PRIVILEGED & CONFIDENTIAL — ATTORNEY-CLIENT COMMUNICATION". The body explains the dispute or investigation in a single sentence, written to avoid prejudicial detail. Numbered scope items follow under the words "EFFECTIVE IMMEDIATELY, you must preserve".

**Where the duty reaches.** Seven kinds of source are named: email (sent, archived and deleted folders included), Slack/Teams/messaging platforms, shared drives and cloud storage, personal devices used for company business (BYOD), paper documents, voicemails, and calendar entries and meeting notes.

**Prohibitions.** Custodians may not delete, modify, destroy or dispose of anything potentially responsive, and they may not auto-delete or "Inbox Zero" email or messaging. For doubtful items the instruction is printed in capitals: "ERR ON THE SIDE OF PRESERVING."

**Limits on talking.** Ordinary work continues, so a custodian may still discuss the underlying business subject with colleagues as the job requires. The notice itself, the litigation and legal strategy are off limits, and passing the notice to direct reports or IT requires coordinating with the legal contact first.

**Closing terms.** Receipt must be acknowledged within three business days. The hold lasts until written notice of release arrives, and custodians may be asked to reaffirm compliance periodically.